**Background commands and background subagents during compaction**

Background commands and background subagents in Claude Code keep running when a session compacts, that is, when the conversation history is summarized to fit the context window. After compaction, Claude Code reminds Claude which of them are still running. The reminder exists so that Claude doesn't start a duplicate of work already in progress.